**Version 3 of the variant manifest contract**

Version 3 (2026-10-13) of the variant manifest contract in the claude-for-manufacturing plugin made one change. It removed the second CAD backend from the allowed values of `cad_backend`, the header field that names the CAD backend, because that backend had never been wired up. Nothing else changed. A version 2 manifest that still carries the removed value is read under the contract's missing-behavior rules, the table that tells the consuming skill, `trade-study-report`, what to do with absent or unsupported data.